**Letting agents use tools that authenticate through environment variables**

Some command-line tools (CLIs), SDKs and other services take their authentication from environment variables. Agents in Claude Managed Agents can work with such services because of an addition Anthropic shipped on June 9, 2026, alongside scheduled deployments for cron-based agent runs. The addition concerns vaults, which can now hold environment variable credentials.